Halfway through a gallery tour, a museum's guide assistant has looked up forty artworks, and every full catalog record is still in the conversation. The developer's fix is a function that chops old lookups out of the message list before each send.

Context editing on Claude Platform moves that job to the API. It selectively clears content from conversation history, and its tool result clearing strategy, `clear_tool_uses_20250919`, removes old tool results before the prompt reaches Claude.

Turning it on takes two additions to the call the guide already makes:

- The `context_management` field in the request to `/v1/messages`, the Messages API endpoint
- The beta header `context-management-2025-06-27`, required because context editing is in beta

The endpoint stays the same, so the developer adds the field and the header to the existing Messages API request and retires the chopping function.